Setup questions in Anthropic's `claude-for-legal` plugins fall into two groups. House style, supervision model, playbook positions and review framework are examples of matters that each plugin asks about for itself. Company-wide facts, namely jurisdictions, regulators, risk appetite, escalation names, size, industry, practice setting, company name and what the company sells, belong in `company-profile.md` and should not be asked again if that file exists. This division is set out in the `ai-governance-legal` plugin's `cold-start-interview` skill.